An art supply retailer streams painting webinars on its own site, and viewers want to see fine brushwork clearly. Mei, the developer, asks where in her code the sharper picture is switched on.

In the Zoom Meeting SDK for Web, HD is set in `client.init()`, the call that initializes the meeting client. The Zoom plugin for Claude documents two options. `enableHD: true` enables 720p, and it defaults to true for SDK 2.8.0 and later. `enableFullHD: true` enables 1080p for webinar attendees, and it applies to SDK 2.9.0 and later.

```javascript
await client.init({
  zoomAppRoot: document.getElementById('meetingSDKElement'),
  language: 'en-US',
  enableHD: true,
  enableFullHD: true,
});
```

Mei's audience consists of webinar attendees, so she confirms that her SDK is at least 2.9.0 and sets `enableFullHD`. The flag for 720p works alongside other requirements, including SharedArrayBuffer being available.